**`attested_completed` and `attested_accepted_risk`**

These two `status` values apply to manual controls, the ones that only a person can check, in the response of `GET /v1/compliance/organizations/{organization_id}/security_posture` from Claude's Compliance API. `attested_completed` marks a manual control that was attested as Completed. `attested_accepted_risk` marks a manual control that was attested as Accepted risk. Both values also tell you that the attestation is in effect at the time the controls were evaluated.